# Auditing tools and schemas before adopting Claude Fable 5.2

Suppose a service on the Claude Messages API defines 45 tools with `strict: true` and requests formatted answers through `output_config.format`. Both settings belong to structured outputs. Work through three checks before pointing it at `claude-fable-5-2`.

**First, does the organization use customer-managed encryption keys (CMEK)?** If it does, Claude Fable 5.2 offers no structured outputs there, even though Claude Opus 5.5 does. Strip `strict: true` and `output_config.format` from the requests being moved, and add validation of the model's output to your own code.

**Second, how many strict tools does one request carry?** Where structured outputs are available, Claude Fable 5.2's schema complexity limits sit below those of Claude Opus 5.6. Claude Opus 5.6 allows 256 strict tools, so 45 fits. Claude Fable 5.2 allows 20, so the identical request draws a 400 error. The strict tool count is only one of the limits, and passing any of them produces the same status, so compare your requests with all of them.

**Third, what can stay as it is?** Coming from Claude Opus 5.5, the tool use patterns and the Messages API are the same. Adaptive thinking, in which the model decides when and how much to think, is always on for both. Forced tool choice gets a 400 from either model, so working Claude Opus 5.5 code has none to remove.

With the audit complete, update the ID in Python:

```python
model = "claude-opus-5-5"  # Before
model = "claude-fable-5-2"  # After
```

A service on Claude Opus 5.6 replaces `claude-opus-5-6` instead.